**Q: My tutoring app runs Claude Sonnet 5.5 at `low` effort, but now and then a student asks something really hard. How do I boost just that one answer?**

Add two per-message effort changes, one going up and one coming back down. Per-message effort is a beta feature that changes the level partway through a conversation, and it requires adaptive thinking.

1. Before the student's hard question, add a change to `high`.
2. After Claude answers it, add a change back to `low`.

The second step is needed because a change doesn't expire after one reply. It holds for every later turn until another change replaces it. Without the change back, the rest of the session would keep running at `high`.